**Pairing session: "The agent saved, so where are its tools?"**

Two engineers are looking at a Kubernetes install of self-hosted Claude Managed Agents. The agent should use a Model Context Protocol (MCP) server, which supplies tools for an internal build system.

**Mira:** `builds.corp.example.com` is on the allowlist and the save succeeded, but the MCP tools are missing.

**Tomás:** What does the name resolve to?

**Mira:** Only `172.16.4.9`.

**Tomás:** By default the server connects to an allowed hostname only at a public address. With a private-only name, the save works and the tools are absent. That address falls in `172.16.0.0/12`, one of three ranges, along with `10.0.0.0/8` and `192.168.0.0/16`, where you can mark the hostname private. Do we control its DNS records?

**Mira:** We do. Why?

**Tomás:** Whoever controls them can point our server at other private addresses, so we list only names we control. Who signed the certificate?

**Mira:** Our own certificate authority.

**Tomás:** Then the server gets the authority's certificate first, saved as `ca.pem`, and the host change follows. If the server values file already sets `server.trustedCA.configMapName`, add the certificate to that ConfigMap's `ca.pem`.

**Mira:** It isn't set.

**Tomás:** Set it to `cma-trusted-ca` and create the ConfigMap:

```bash
kubectl -n cma-server create configmap cma-trusted-ca --from-file=ca.pem
```

After that, list the name in both places, with no port in `private_hostnames`, and apply the change:

```yaml
mcp:
  allowed_hostnames:
    - builds.corp.example.com
  private_hostnames:
    - builds.corp.example.com
```